**Our org got EFS access yesterday, yet no workspace seems to be using it. Did something fail?**

What you describe is the expected state. Getting access to Enterprise Frontier Safeguards (EFS), in beta on Claude Platform, doesn't turn EFS on for any workspace. An Organization Admin has to do that separately in the Claude Console, for each workspace that should use it. The Default Workspace isn't a candidate, because it can't use EFS.

Access did change one thing already: it turned on the Compliance API for your organization. So right now you have the Compliance API on and EFS off everywhere. The next parts of setup are adding your cloud resources (storage buckets and encryption keys) and then turning EFS on workspace by workspace.